**Decision Guide: Three Choices in build-mcp-server**

Before it scaffolds a project, the `build-mcp-server` skill of the MCP Server Dev plugin for Claude settles three design questions about an MCP (Model Context Protocol) server. Each question has a set of named options.

**Which deployment model?** The skill recommends one of five:

- remote HTTP
- elicitation
- MCP app
- MCPB
- local stdio

The last two options are connected through another skill in the same plugin. `build-mcpb` takes a local stdio server and packages it with its runtime as an installable MCPB bundle. The person who installs that bundle does not need Node.js or Python on their machine, which matters when a local server is meant for other people to run.

**Which tool-design pattern?** Two patterns are on offer. In one-tool-per-action, each action gets its own tool. The alternative, search+execute, is the pattern the plugin associates with large APIs, so the size of the API is the factor that points toward it.

**Which framework?** The skill picks either the TypeScript SDK or FastMCP for Python.

| Question | Options |
|---|---|
| Deployment model | remote HTTP, elicitation, MCP app, MCPB, local stdio |
| Tool-design pattern | one-tool-per-action, search+execute for large APIs |
| Framework | TypeScript SDK, FastMCP for Python |